Good-standing drops in the Claude API are scoped by the model that receives the request. The covered models are the Claude Fable and Claude Mythos models, three Opus versions (Claude Opus 5.6, Claude Opus 5.5, and Claude Opus 5), two Sonnet versions (Claude Sonnet 5.6 and Claude Sonnet 5.5), and Claude Haiku 5.5. On these, the API can remove a thinking block, meaning reasoning returned from an earlier turn, if it came from another account that is no longer in good standing. The request still goes through, minus that reasoning.